One listed backup model may never get its turn, leaving the user with a refusal even though `fallbacks` was set. Check how the conversation was sent to the Claude API: requests on a message thread might have a fallback model skipped by server-side fallback, which is in beta. Dropping the thread and including the whole conversation in the request makes that model reachable as a fallback.